The patent mode of `/claim-chart`, a litigation-legal skill in Anthropic's claude-for-legal repository, has Claude load its working materials before charting. The list covers the patent, the asserted claims, the specification, and the prosecution history if it is available. It also covers the thing being compared, either the accused-product material or the prior art reference, and any Markman order (a court's ruling on claim construction) or stipulated constructions.